`results_table(rows, *, numbered=False, ref="baseline")` is a Python helper defined in the Claude Cookbook's "Cost Optimization on the Claude API" notebook. It returns an HTML table that compares agent configurations, so quality and cost appear side by side. With the default `ref`, the last column reads "vs baseline." The header is built like this:

```python
head = [
    "config",
    "trials (pass/n)",
    "mean pass",
    "requests",
    "$ / task",
    "$ / 10k tasks",
    f"vs {ref}",
]
if numbered:
    head.insert(0, "#")
```